Several screen shares can be active at once in the Zoom Video SDK for Windows, and one user can even have multiple active share actions. If an app fails to handle multiple shares, the cause given by the Zoom plugin's video-sdk skill is that it does not track subscriptions by ShareAction. The remedy is a map whose key is the share action pointer received in `onUserShareStatusChanged`, declared for example as:

```cpp
std::map<IZoomVideoSDKShareAction*, bool> subscribedShares_;
```